After reviewing their usage, a person may want to set break reminders or quiet hours in Claude. On iOS and Android, and on the web in the older Settings layout, the monthly recap links to these controls through a shortcut called "Decide when Claude is off." The older layout also places "Set quiet hours and breaks" under the recap's activity chart. Outside that older layout, the place to go is Settings > Wellbeing. The routes through the recap depend on it being visible, which takes memory turned on and a Free, Pro, Max, or Ultra plan.